The closing-the-loop play in Anthropic's AI-native SDLC playbook (August 21, 2026) keeps detection deterministic. A script watches a metric, Claude is invoked only after a control band (a statistical range around the metric's baseline) is breached, and the response tier sets what Claude may do. Tier boundaries are enforced from version-controlled config, while permissions and managed settings deny production access. Invocations, findings and triage decisions are logged with a timestamp. A service owner triages and approves findings, the resulting changes pass through the normal PR review gate, and any runbook the agent can trigger was approved in advance.